Whether an app can display Claude's notes between tool calls depends on which product it's built on. An agent defined in Managed Agents can't, since it has no `thinking` field and so no display setting; its progress is followed with session events instead. An app on the Messages API can, on select models such as Claude Sonnet 5.6 and with the `thinking-display-updates-2026-08-18` beta. These notes are called progress updates, and they appear once `thinking.display` is set to `"updates"`.